Giving Claude a list of tools says which tools are available, but a developer may also want to state how Claude should go about calling them. The Claude API handles that with a separate request parameter. With the Anthropic Python SDK, the tool definitions go in the `tools` argument of `client.messages.create`, and the instruction about how to call them goes beside it in an argument named `tool_choice`. Its value is an object with a `type` key, for example:

```python
tool_choice={"type": "auto"}
```